**Q: Which platforms give me the widest choice of models for having Claude click around websites from the TypeScript SDK, and what's on the menu?**

Four platforms tie for the longest list: the Claude API, Claude Models on Google Cloud (Anthropic managed), Claude Models on Google Cloud (Google managed) and Microsoft Foundry (hosted on Anthropic). For the beta browser and computer use SDK toolsets, the Python and TypeScript classes that connect Claude to your browser or desktop, all four list the same 14 models through the Messages API:

- **Fable:** Claude Fable 5.2, 5.1 and 5
- **Mythos:** Claude Mythos 5.2, 5.1 and 5
- **Opus:** Claude Opus 5.6, 5.5, 5 and 4.8
- **Sonnet:** Claude Sonnet 5.6, 5.5 and 5
- **Haiku:** Claude Haiku 5.5

Amazon Bedrock, Claude Platform on AWS and Microsoft Foundry (hosted on Azure) list fewer models.